**Hard Requirements in a Trade Study: Disqualification Versus Low Scores**

A trade study compares design options against weighted criteria and ranks them by weighted total. Some requirements, however, are not criteria to be traded against one another. The trade-study-report skill in the Claude for Manufacturing plugin, published in Anthropic's `anthropics/claude-plugins-official` repository, calls these hard requirements and gives three examples of violating one: exceeding the envelope, missing a mandatory certification, and failing a pass/fail load case. An option that does any of these is, in the skill's words, "disqualified, not low-scoring."

The skill's decision-memo reference explains why the distinction matters. Mixing the two categories is described as a common error that fails in a specific and dangerous way. If a disqualified option is left in the scored ranking, strong scores on the remaining criteria can still carry it to the highest weighted total. A reviewer who skims the ranking then sees a winner, when the design is in fact one that legally cannot ship.

To prevent this, the skill tells Claude to maintain two lists and keep them apart for the whole study. The ranked comparison contains only the options that meet every hard requirement. The constraint compliance summary contains every disqualified option, each with the particular requirement it violated named plainly. A disqualified option is not placed at the bottom of the ranking with a low score.

The separation carries into the decision memo, where every option that was not picked receives its cause. For a disqualified option, the memo names the constraint. Options that lost on scores are handled differently: the memo says so if an option never won under any plausible weighting, and it names where an option does win if it won under some weightings but not the stated one.